**One of our compliance review notices came back with `"case_ids": []`. I assumed every notice had to be tied to a case. Is the data broken?**

The data is fine. In the Claude API's beta Compliance API, the `case_ids` field of a review notice lists the IDs of the cases the notice is about, each in the form `rvc_...`. The array is empty when the notice is about the whole organization rather than particular cases.

Code that reads `GET /v1/compliance/review/notices` should handle anything from zero case IDs to several. For a notice with an empty array, `organization_id` identifies the organization it is for, and `message` contains the text Anthropic sent.